**Switching between several open mod panes**

With two or more mod panes open in Claude Code, you can set up keys that step forward or backward through them. The actions for this ship unbound, so they do nothing until you give them keystrokes in the keybindings file, which `/keybindings` creates or opens. Put the bindings in a `Global` block, because that is the context where the actions apply as long as more than one pane is open. Forward is `pane:next`, and backward is `pane:previous`.